`['type' => 'ephemeral']` is the value given to `cacheControl`, the prompt cache marker in the Anthropic PHP SDK. The array accepts a second entry, `'ttl' => '1h'`, which makes the cache's time to live (TTL) one hour on the Claude API. The type stays `ephemeral` in both forms.

```php
$marker        = ['type' => 'ephemeral'];
$oneHourMarker = ['type' => 'ephemeral', 'ttl' => '1h'];
```